Snowmaking plans at a ski resort come from a terrain model that needs several minutes per slope. The developer of the operations assistant, which uses Claude Opus 5.5, wants chat to continue meanwhile, and he assumes that the platform will take the job off his hands and ping him afterwards.

Async tools on the Claude Messages API keep the chat going, but the job stays with his application. The app answers the call at once with a `tool_result` block carrying `status: "running"`, and it owns four duties:

1. Run the terrain model.
2. Track which calls are still running, because the API doesn't report them.
3. Do the waiting, because the API keeps no connection open and measures no timeout.
4. Send each `tool_result` when its output is ready.

If he prefers Anthropic to run the tool loop, async tools also exist in Claude Managed Agents.